An architecture firm opens a new Slack channel for every building project. Each time, an office manager adjusts by hand how Claude should behave there: one channel needs metric units, another needs answers in Portuguese. The firm's developer wants the project intake system to do this work.

The Claude Tag API fits, provided the firm is a Claude Enterprise organization, since the API is in beta and limited to those. Claude Tag is Claude acting as a teammate in Slack: a person mentions Claude in a channel, and Claude replies in the thread. Through the Claude Tag API, the firm's own systems change and audit Claude Tag's settings for Slack channels and workspaces, and control what Claude can access in them. The intake system can then store each project channel's instructions itself, and nobody has to configure those channels manually.